An 80/20 split describes the first results DXC Technology got on a regulated benefits calculation. First-pass output was right 80% of the time, and the other 20% of decision-making was handed to claims experts, whose review went on to train the model further. Anthropic's customer story on DXC reports these figures for the company's workers' compensation Smart App, a purpose-built agent that runs on Claude.